Having several Claude organizations does not mean filing several times. A company picks the organization where it intends to use the program or the data retention exemption for Covered Models, the models that require data retention, and submits from there once. If customers are served from a separate organization, that organization is the one to submit. After approval, a company on Claude Platform can link the rest. Government agencies are the exception to the single submission, since each files its own. This is how applying works for Enterprise Frontier Safeguards (EFS), in beta.